# How a Solo Lawyer Can Prepare for `/cold-start-interview` in litigation-legal

The `/cold-start-interview` skill in Anthropic's litigation-legal plugin asks for seed documents, which are exemplars that Claude reads to learn how a practice works. A solo user runs the solo path and then the firm-associate path, so materials for both are relevant.

1. **Note your tools.** You will be asked which case management software you use (Clio, MyCase, PracticePanther, Smokeball, Rocket Matter, paper files, spreadsheets or other) and where matter documents actually live (Google Drive, Dropbox, OneDrive, a local filesystem or the case-management tool's storage).

2. **Gather house-style exemplars.** The skill requests a recent client update letter or email, a retainer or engagement agreement (a redacted copy is fine), and a hold notice if you have issued one. If you upload no client update or retainer, Claude is told to offer a standalone, reusable memo of your house-style rules.

3. **Choose a brief.** Part C wants a prior brief in house style, taken from any case, along with the case theory memo if one exists. Claude extracts the brief's citation format (Bluebook, ALWD, local rules), section structure, heading conventions, tone and length norms. These feed `/brief-section-drafter`, so later sections match your style and not a generic template.

4. **Find your review formats.** Part D opens by asking for a privilege-log format, chronology format or review-protocol document. If you have none, expect questions on your eDiscovery platform (Everlaw, Relativity, DISCO, Aurora), coding categories, who makes privilege calls, the log format, and key custodians and date range. The skill also has Claude offer to write the review protocol and priv-log format up as a standalone reference to share with a review team.